Plan approvals in a Claude Code agent team need re-sending once `/clear` or `/resume` has been used, and asks from a teammate whose lead is gone are turned down. Both follow from a check added in release 2.1.323, which confirms that the team lead is the origin of a request. The check is made by split-pane agent teammates.